**What text belongs in a progress update for a running tool call?**

*I'm new to async tools on the Claude Messages API. For each update I was going to resend the whole build log so far. Is that right?*

Don't resend the log. A progress update is a later `tool_result` block with `status: "running"` for a call that is still in progress, and its `content` should do two things. It should state that the work is still running, and it should carry only output you haven't sent before. The job ID is the one thing you may repeat. If your last update covered the first part of the log, the next one holds the job ID, a note that the job continues, and just the lines produced since then.